**Q: I've run `setup_anndata()` for scVI. How can I see what actually got registered before I start training?**

Call `view_anndata_setup` on the scVI model class and pass it your AnnData object, the container that holds your counts and metadata. This is the check given for scVI in the data preparation reference of the scvi-tools skill, part of Anthropic's Bio-Research plugin in the GitHub repository anthropics/knowledge-work-plugins.

```python
import scvi

scvi.model.SCVI.setup_anndata(adata, layer="counts", batch_key="batch")
scvi.model.SCVI.view_anndata_setup(adata)
```

The first call registers the data for the model, naming the layer with raw counts and the batch column in `adata.obs`. The second call is the one that lets you view that registered setup.